Lost gloves, goggles and phones pile up at a ski resort, and its Ruby app describes each found object with a `BaseModel` class called `LostItem`. The developer wants Claude to work through the weekend's handwritten-note transcripts in one bulk submission and plans to drop `LostItem` straight into each request.

Message Batches, the Claude API's way to submit many requests as one job, fits the bulk work, but that shortcut does not. In the Claude Ruby SDK, the `params` of a batch request don't accept a `BaseModel` class, and a `BaseTool` class is refused in the same way. Tools and schemas have to be passed as hashes.

The class is still useful, because it can hand over its own schema:

```ruby
schema = LostItem.to_json_schema
```

The developer puts `schema` inside the hash under `params`, then submits everything with `client.messages.batches.create`.